Aurora, the read-only Consilio connector for Claude, limits its results to the access a user already holds. Its Claude marketplace listing states: "Every response is scoped to what you're already entitled to see on the Consilio web products." By that account, the matters, workspaces and documents Claude can return through Aurora are the ones the same user could view on Consilio's web products.